**Q: What kinds of bugs are coding agents supposed to catch that I'd miss on a deadline?**

Anthropic's article on the key benefits of agentic coding lists four examples: race conditions in concurrent code, memory leaks in long-running processes, security vulnerabilities in input handling, and N+1 query patterns that degrade database performance. The article notes that code quality often slips under deadline pressure, when developers take shortcuts, miss edge cases, or skip documentation. It says agentic systems, meaning AI agents such as Claude Code that execute development tasks autonomously, approach quality systematically by analyzing every change against established patterns and best practices, which lets them identify potential issues a developer might overlook.